When the page is opened outside the Zoom client, initializing the Zoom Apps SDK ends in a `catch` block that tells the user what happened and offers the install route:

```javascript
document.getElementById('content').innerHTML =
  '<div class="error">Not running inside Zoom client. ' +
  '<a href="/install">Install App</a> to get started.</div>';
```

A page that is still showing "Loading..." after 3000 milliseconds gets a different message, "SDK timed out", again with a link to `/install`. Both the error handler and the 3-second timeout are in `public/index.html` of the Zoom plugin's Hello World Zoom App.